A browser action that the safety classifier flags on an approved site used to be refused, and now it comes to the user as a question. Claude Code 2.1.299 made this change for Claude in Chrome in Cowork cloud sessions that are not in auto mode, with the exception of cases where managed settings apply. For Cowork cloud sessions that are in auto mode, the release tightened a different path. Prompts for shell commands or subagents wait or get denied there, because a `PermissionRequest` hook has lost the ability to approve them.